Restricting who may install a plugin can leave Claude's use of it in Slack unchanged. The plugin may keep loading after it has been limited to a group of members, and also after its installation settings mark it `not_available`. The explanation is that it still sits in a Claude Tag Bundle, which loads plugins in the Slack channels and workspaces it's attached to. Check the Bundle's plugin list with the Claude Tag API (beta, Claude Enterprise only) and remove the plugin there.